The `root-cause-capa` skill in Claude for Manufacturing has Claude verify time alignment in four steps. First, convert every data source onto one zone-aware timeline and name the zone in the output. Second, apply the known per-source offset from the self-check, the clock difference measured during `onboarding`. Third, find at least one event visible in two data sources and confirm they now agree. Fourth, state the residual uncertainty. The usual anchor for the third step is a production stop appearing in both the MES (manufacturing execution system) export and the historian.